**Pre-merge checklist: Go code that streams a Claude Managed Agents session**

Run through these items for any change that touches `client.Beta.Sessions.Events` in the Anthropic Go SDK.

- [ ] **The stream is opened with all three arguments and closed.** The SSE (server-sent events) stream comes from `StreamEvents`, which takes the context, the session ID and an `anthropic.BetaSessionEventStreamParams{}` value. A deferred `Close` follows it.

```go
stream := client.Beta.Sessions.Events.StreamEvents(ctx, session.ID, anthropic.BetaSessionEventStreamParams{})
defer stream.Close()
```

- [ ] **Events are read with `Next` and `Current`.** The loop condition is `stream.Next()`, and the body begins with `current := stream.Current()`. Helper functions that accept an event declare the parameter as `anthropic.BetaManagedAgentsStreamSessionEventsUnion`.

- [ ] **The stream's error is examined after the loop.** Look for `if err := stream.Err(); err != nil` below the closing brace.

- [ ] **Exits name the loop.** The label `events:` stands before `for stream.Next()`, and the type switch leaves with `break events`. That statement appears for a terminated event and for an idle event whose stop reason is not `requires_action`.

- [ ] **Confirmations point at the right event.** When a streamed event has `EvaluatedPermission` equal to `anthropic.BetaManagedAgentsAgentEvaluatedPermissionAsk`, a tool call is paused for a decision. The reply goes through `client.Beta.Sessions.Events.Send`, with this entry in `Events`, where `result` is the allow or deny constant the code chose:

```go
OfUserToolConfirmation: &anthropic.BetaManagedAgentsUserToolConfirmationEventParams{
    ToolUseID: current.ID,
    Result:    result,
},
```

  Verify that `ToolUseID` is the `ID` of the event that carried the `ask`, and that the error returned by `Send` is handled.